Boston, on September 16, was set as the first stop in an all-new group of cities Anthropic planned to visit in fall 2026. Anthropic said on September 10, 2026 that the trip would gather further feedback from small businesses and entrepreneurs to improve its product. Following earlier workshops in places such as Chicago, Dallas and San Jose, this new round was announced as part two of the Claude SMB Tour.